**Path for Claude Code's managed settings file?**

*Dropping an org policy file on each machine. Need the location per OS.*

Claude Code's file-based managed settings use the filename `managed-settings.json` everywhere, and the directory depends on the operating system:

| Platform | Path |
| :- | :- |
| macOS | `/Library/Application Support/ClaudeCode/managed-settings.json` |
| Linux and WSL | `/etc/claude-code/managed-settings.json` |
| Windows | `C:\Program Files\ClaudeCode\managed-settings.json` |

WSL shares the Linux path and doesn't read the Windows file by default. This file mechanism is available on all platforms and has medium priority, below server-managed settings and the plist or HKLM registry policy, and above the Windows user registry under HKCU.